**I've chatted with Claude for months without ever spotting a token. Are they something only researchers care about?**

Not seeing them is normal. Tokens, the smallest units a language model handles, are typically hidden from anyone interacting with the model at the "text" level, where you write sentences and read sentences. Underneath, the characters you give Claude are encoded into tokens for the model to process. They become relevant, for developers as much as researchers, once you examine a model's exact inputs and outputs. If you reach the point of asking precisely how many tokens a prompt contains, token counting with the Claude model you plan to use gives the exact number.